Writing MCP tools, testing them, and hosting the server for other people to use are the things a developer can learn in one course about connecting Claude to an API through MCP (Model Context Protocol). That course is offered by Claude Academy at academy.claude.com/courses/build-an-mcp-server, and it covers building an MCP server for an existing API.